**Reviewing a third-party Agent Skill before it goes into our Claude setup. I read `SKILL.md` and it looks harmless. Done?**

Not yet, because `SKILL.md` is only one of the files to check. When you must use an Agent Skill of untrusted or unknown origin, apply extreme caution and audit everything bundled with it before first use: `SKILL.md`, scripts, images, and any other resources. As you go through them, look for:

- network calls you didn't expect
- unusual patterns of file access
- operations that don't match the Skill's stated purpose

A slide-formatting Skill whose script opens unrelated files would fall under the last two. Handle the decision the way you would handle installing software, and take particular care when the destination is a production system with access to sensitive data or critical operations.